A deployment job for a warehouse inventory assistant crashed right after telling Anthropic about its Google Cloud Storage bucket, before it saved the returned identifier. On the rerun, the same Admin API request fails with `storage_already_registered` in `error.details.error_code`.

The job is configuring customer-owned storage, the Enterprise Frontier Safeguards (beta) feature that keeps a workspace's Sealed Safety Data in your own cloud bucket. Each registration creates an External Storage, Anthropic's record of the bucket. This code says the organization has registered that bucket before, so the first run succeeded and the record exists.

The developer can recover the lost identifier with this request:

```
GET /v1/organizations/external_storage
```

Find the External Storage for that bucket, take its `id`, and continue setup with it. Adding the lookup as the job's handler for this code lets a rerun pick up where the crash left off.